The lbo-model skill in the model-builder plugin of Anthropic's financial-services GitHub repository closes its verification checklist for LBO (Leveraged Buyout) models with four logical sanity checks. Numbers should be of a reasonable order of magnitude. Trends should make sense, showing growth, decline or stabilization as expected. There should be no obviously wrong values, such as negatives where positives belong or impossible percentages. Key outputs should fall within reasonable ranges for the type of analysis.